Mei has had a few contributions accepted in the Model Context Protocol (MCP) project and wants to take on more responsibility. She is searching for a sign-up form that would match her with an experienced contributor, and she cannot find one.

The MCP Governance Working Group covers this area, but it does not run such a scheme. In v0.1 of its charter, the group encourages mentorship as a culture and not as a formal pairings program, so Mei should not wait for the group to assign her a mentor. The group also stewards practice for movement across the tiers of the contributor ladder, through which people advance in the project, and it does so in coordination with SEP-2148. If Mei finds that the path between tiers is unclear, she can raise the concern in `#governance-wg`. Structural changes to the ladder require Core Maintainer approval.